When Anthropic has verified the identity of a plugin's developer, the Claude marketplace shows the developer tier Verified on that plugin's listing. One plugin with this tier is made by Atlan and builds an agent that answers data questions. It is listed under the name Analytics Agent.